**`McpServerName` or `MCPServerName`?**

*I maintain a C# service and a Go service and assumed the agent config fields were named identically in both. Are they?*

Mostly, but the MCP fields differ in capitalization. For Claude Managed Agents (beta), the C# and Go SDKs share `Tools`, `Name` and `DefaultConfig.PermissionPolicy`, the last being where a toolset's permission policy is set. The split looks like this:

| Purpose | C# | Go |
| --- | --- | --- |
| Server that an MCP toolset refers to | `McpServerName` | `MCPServerName` |
| Array of MCP servers | `McpServers` | `MCPServers` |

Go capitalizes the whole acronym, while C# capitalizes only its first letter. In either language, the server name on the `mcp_toolset` entry must match the `Name` of a server in the array.